**Which Admin API call releases a workspace from our own bucket?**

*I expected some kind of detach method on the storage record. Python SDK, Enterprise Frontier Safeguards.*

Detaching is an update on the workspace, made once for each workspace that uses the bucket. Enterprise Frontier Safeguards (EFS) is in beta, and the call passes `efs-2026-10-01`:

```python
client = anthropic.Anthropic()

workspace = client.beta.organization.workspaces.update(
    "wrkspc_01AbCdEfGhJkLmNpQrStUvWx",
    inference_data_privacy={
        "safeguards_storage": {"type": "internal"},
        "human_review": {"type": "enabled"},
    },
    betas=["efs-2026-10-01"],
)
```

Of the two storage fields, only `safeguards_storage` changes here. If the workspace's `transcripts_storage` names the same bucket, add it to `inference_data_privacy` with type `internal`, and both change in one request. Be aware that `safeguards_storage` on `internal` takes the workspace out of EFS, and that open Safety Cases should be answered and closed before you run this.